The unified directory of skills, connectors, and plugins opens from the left sidebar in Claude or Claude Desktop. The steps are:

1. Open Claude or Claude Desktop.
2. Click "Customize" or "Plugins" in the left sidebar. On the web, the Customize page at claude.ai/customize is another way in.
3. Click the tab to view: Skills, Connectors, or Plugins.
4. Open the Discover tab.